**Q: My agent sends one long, unchanging system prompt for every task in a run. How do I get later tasks to reuse it from the prompt cache?**

Set an explicit cache breakpoint on the system prompt. In the Claude Messages API, pass `system` as a list of blocks instead of a plain string, and put `cache_control` on the text block. In the Anthropic Python SDK:

```python
system = [{"type": "text", "text": system, "cache_control": {"type": "ephemeral"}}]

r = client.messages.create(
    model=model,
    max_tokens=4096,
    system=system,
    tools=tools,
    messages=messages,
)
```

Later requests, such as the next tasks in an eval, then read the static prefix from cache instead of rewriting it. The Claude Cookbook's cost optimization guide (August 9, 2026) uses this pattern for its claims agent.